Jonas is writing an export job and wants every file of a multi-file Artifact version bundled into one download. His first draft assumes each response can be unzipped.

The Claude Compliance API can bundle the files, with limits. The endpoint is:

```
GET /v1/compliance/apps/code/artifacts/{artifact_id}/versions/{version_id}
```

With `multi_file_format=zip`, a version that has more than one file comes back as a ZIP archive of its files. Two conditions apply. The version must contain more than one file, and it must not belong to a Claude Doc or a Claude Sheet, that is, an Artifact whose `artifact_type` is `claude_docs` or `claude_sheets`. Jonas should not unzip unconditionally: single-file versions and those two Artifact types fall outside the ZIP behaviour. The body is streamed in chunks with no `Content-Length`.